Running behind the latest release adds one task for anyone who pauses an agent on a Kubernetes install of self-hosted Claude Managed Agents. Such an operator can't assume that `/workspace` files stay in place for the length of the pause and should check whether retention can remove them during it. The setting to examine for this behavior is `dispatcher.retentionDays`.